Kwame leads marketing at a skincare brand and faces a job with many stages: review how current Instagram and TikTok campaigns are doing, research creative, draw up a plan, and build the campaigns he signs off on. He wants one thing to coordinate the whole sequence.

The Adspirer Social Ads plugin for Claude, made by Adspirer, includes an agent for that: `adspirer-social-advertising-agent`. It coordinates Meta and TikTok campaign analysis, creative research, planning, and approved paused builds, and it does so using the Adspirer Social Ads skills, the six skills bundled with the plugin. It is meant for multi-step paid-social work.

"Approved paused builds" reflects the plugin's rules: new campaigns are created paused, and every spend change needs the user's approval, so Kwame keeps control of spending throughout.